**Q: I work in marketing and I'm curious what Zapier's marketers actually do with Claude day to day. Do they just paste prompts into a chat?**

They have gone further than that. According to Anthropic's Claude Enterprise case study, Zapier's product marketing team uses Claude extensively for customer-facing content, ranging from blog posts to social media and keynote presentations.

The team has also built automated workflows with three steps. Claude drafts the content, saves the draft to Google Docs, and then notifies team members in Slack so that they can review it. The workflow ends with a person looking at the draft, since the Slack notification is a request for review.